Amara designs screens for a fitness studio's Android app, which will offer live group classes over video. She is sketching the moment before a member enters a class and needs to know what information the app must have ready.

The Zoom plugin for Claude answers this on its Android Lifecycle Workflow page. According to that page, an Android app joins a Zoom Video SDK session with three inputs: the session name/topic, a display name, and the token. The wording of step three is "Join session with session name/topic, display name, and token."

The token is already in hand by then, since the workflow's first step requests it from the app's backend using the app's auth context. The second step initializes the SDK and registers core listeners. Amara's flow has to make sure that the session name/topic and the member's display name are also available before the join.